After merging a large cleanup, the developer of a fleet-maintenance agent sees fewer broken conversations and slightly odd answers, with no way to trace either to a particular edit. The agent runs on Claude Fable 5.2 through the Claude API. It had been re-rendering its system prompt, trimming old tool results and truncating history.

Each of those is a separate cause of preserved-thinking breaks, where a replayed `thinking` block no longer matches the `system` prompt, `tools` and messages recorded in its `signature`. The workable approach is one change per cause. The developer applies a diff, replays captured conversations, and compares break share (the share of conversations with a break) and first-break turn before and after, then keeps or reverts it. A fix that affects behavior also needs an eval to confirm quality, safety fixes aside. Until an eval exists, such a diff is tagged as needing one.